**Making sense of the less obvious permission names**

A shop owner installing Claude's browser helper wonders why it needs alarms, downloads, and a permission with a very long name.

Besides its browser-control permissions, the Claude in Chrome extension, for paid Claude plans, requires these:

- `sidePanel`: appear beside the page being browsed.
- `storage`: keep preferences after the browser closes and reopens.
- `alarms`: run scheduled tasks at times the user chooses.
- `notifications`: alert the user when a task finishes or needs action.
- `offscreen`: play notification sounds in the background.
- `downloads`: download files from websites and open them when asked.
- `declarativeNetRequestWithHostAccess`: identify the extension to Anthropic's servers, which helps Anthropic understand usage and troubleshoot issues.
- `nativeMessaging`: integrate with Anthropic products on the computer, such as Claude Desktop or Claude Code, once Anthropic enables that capability.

She has to grant them in order to install and use the extension.